**Q: I've used a different AI assistant for a long time and it knows a lot about my work. If I switch to Claude, do I start from zero? And am I stuck if I want to leave later?**

No on both counts. Claude's memory import and export features transfer memory in both directions. You can import memories from another AI provider into Claude, and you can export your Claude memory to keep as a backup or to migrate to another service. Imports are available on the web and Claude Desktop for Free, Pro, Max, Ultra, Team, and Enterprise plans, except Enterprise organizations on the legacy memory experience. Memory imports are experimental and still in active development, so Claude may not always successfully incorporate what you bring over.